**Q: I'm building my first Zoom Team Chat bot. It worked after lunch, but now I get "ngrok session expired". What happened?**

The Team Chat troubleshooting guide in the partner-built Zoom plugin for Claude (in the anthropics/knowledge-work-plugins repository) puts this error down to a time limit: free ngrok URLs expire after 2 hours.

It offers two fixes. In the short term, restart ngrok and update the Bot Endpoint URL, the address configured in Zoom Marketplace, which has to match the ngrok URL for webhooks to arrive. The guide starts ngrok like this:

```bash
ngrok http 4000
```

The long-term fix is to move to a paid ngrok plan or to deploy the app to production.